**Credentials in Claude Code cloud sessions**

Cloud sessions in Claude Code always authenticate with the user's Claude subscription credentials. Defining `ANTHROPIC_API_KEY` or `ANTHROPIC_AUTH_TOKEN` in the cloud environment doesn't override them. This differs from the Claude Code CLI, where both of those environment variables rank above the subscription OAuth credentials that `/login` provides when multiple credentials are present.